**Configuring Claude Code with a plist or the Registry**

An administrator who wanted to configure Claude Code through the Windows Registry, or through a plist on macOS, was able to do so from February 24, 2026. Release 2.1.51 was the version that allowed it. The settings that could be supplied by either of these two routes were Claude Code's managed settings.